Understanding how data on Synapse was processed in the past means looking at where it came from and what happened to it. A researcher can ask Claude for the processing history of file syn51543273, or for the lineage and upstream dependencies of a dataset. This kind of record is called provenance information, and Claude retrieves it for Synapse entities with the Synapse.org connector.